Aiko is a student trying out a way to grade how well Claude uses a function she wrote. She has copied all the helper code into her notebook, but nothing happens yet, and she isn't sure which lines actually start the test.

In the Claude Cookbook "Tool evaluation" notebook (Python, September 10, 2025), three statements do it:

```python
tools = [calculator_tool]
report = run_evaluation(eval_path="evaluation.xml", tools=tools)
print(report)
```

The first puts the example calculator's tool definition, `calculator_tool`, into a list. The second passes that list along with the task file `evaluation.xml` to `run_evaluation`, which runs the tasks and returns the report text. The third prints that text. Because `run_evaluation` returns the report as a string, Aiko sees only progress messages until she adds the `print(report)` line.